Prompt caching on the Claude API needs an identical message prefix between requests. For a background summarization call to share the main chat's cache, the Claude Cookbook's session memory recipe (Anthropic Python SDK, model `claude-sonnet-4-6`) therefore leaves the system prompt unchanged and appends the summarizing instructions, `SESSION_MEMORY_PROMPT`, as a final user message. The history passes through `add_cache_control`, a helper that marks the last user message for caching. This request is made by `_create_session_memory` in `InstantCompactingChatSession`.

```python
client.messages.create(
    model="claude-sonnet-4-6",
    max_tokens=5000,
    system=self.system_message,  # Same as main chat for cache sharing
    messages=add_cache_control(messages)
    + [{"role": "user", "content": SESSION_MEMORY_PROMPT}],
)
```